**Q: I'm pretty new to this. Couldn't I just tell the agents in my prompts not to run certain commands? And do I have to use the Migration Kit's list exactly as shipped?**

The Claude Code Migration Kit puts its in-loop bans, the commands agents must not run inside migration loops, into the deny rules of `.claude/settings.json`. In its words, they are banned "by configuration, not by asking nicely." You are not meant to keep the shipped list unchanged. It is a template, so substitute the build and test commands of your own target. You should also remove or adjust the rules for any phase in which the human or the build daemon needs those commands back.